# Design note: letting members of a Claude organization export their own data

**Problem.** Members sometimes want a copy of their own Claude chats. The organization data export is a poor fit, since it covers everyone and only a Team or Enterprise Primary Owner can run it.

**Decision.** Turn on "Allow members to export their own data", found in the "Data management" section. Either an Owner or a Primary Owner can change this setting.

**What members do.** With the setting on, each user starts an export from Settings > Privacy. They need Claude on the web or Claude Desktop, because exports aren't available in Claude for iOS or Claude for Android.

**How the two exports differ.**

- *Chats:* a member's export is limited to that user's own chats, while the organization export holds the organization's conversation data.
- *Artifacts:* a member gets links to the artifacts they own. The organization export adds each shared artifact's Explore status and labels, what the organization features, and the hearts users gave, without names.
- *Claude profiles:* these are found in each person's own export and not in the organization export.

**Limits to tell members about.** A member's export doesn't include the contents of uploaded files. Artifacts come as links, so anyone who wants a copy should open the artifact and then export or download it, if that's available.